`.claude/commands/review-pr-ci.md` is a slash command file in the anthropics/claude-cookbooks GitHub repository. Its job is to review a pull request (PR) and post the resulting review to GitHub. The file describes itself as designed for CI/automated environments, where CI means continuous integration. It takes a single argument, `$ARGUMENTS`, which holds the number of the PR to review. The frontmatter summarizes the purpose in one line:

```
description: Review a pull request and post the review to GitHub (CI/automated use)
```